Some competitors of a drug merit only a listing with minimal research: preclinical programs on a different target, and withdrawn or failed programs whose failure doesn't bear directly on the drug under study (those whose failure does are Level 2). A step above them, Phase I programs on other targets and early adjacent mechanism programs get brief coverage for awareness. In the threat scale of Anthropic's asset-comps skill, published in the anthropics/life-sciences repository, the first group is Level 4 and the second is Level 3.